**Egress blocking for benchmark-derived evals**

Egress blocking restricts which outside hosts an agent can reach over the network. It is an option to consider when two conditions hold together: the eval derives from a public benchmark, and the Claude-powered agent being tested has web or network tools. Public mirrors of a benchmark often include its solutions, so the answers are reachable through the internet even when the local environment is clean. The hosts to block are the benchmark's repo and its solution mirrors.